**Three questions a returning coding agent needs answered**

What is finished and what is next? How much work is in scope? Which script starts or initializes the project? An agent with written answers to these at session start can skip exploring the code base again and avoid going back over earlier decisions. The first answer lives in the progress log, the second in the feature checklist, and the third in a pointer to the startup or initialization script. All three are kept as files of Claude's memory tool under its multisession software development pattern.